**Q: I've been reading about the Zoom Virtual Agent on Android and I think I have this straight: my Kotlin or Java code fires the `support_handoff` event, and the JavaScript side picks it up. Is that right?**

The direction is the other way around. According to the Android reference map in the virtual-agent skill of the Zoom plugin, a partner-built Claude plugin in Anthropic's knowledge-work-plugins repository, `support_handoff` events in the observed samples are emitted from JavaScript and consumed in the native layer. So in those samples the JavaScript side sends the event, and the native Android code, written in Java or Kotlin, receives and handles it. The map gives this as a pattern seen in the samples. Zoom's JavaScript events documentation for Android, which the map links, is at https://developers.zoom.us/docs/virtual-agent/android/javascript-events/.